**Anti-formatting rules and Claude Fable 5.1**

Anti-formatting rules are prompt lines such as "avoid bullet points" that were written because earlier Claude models overused bullets and bold in chat. Claude Fable 5.1 leans the other way: it uses bold less and is less likely to reach for headers, lists, or quotation marks. When its chat replies carry less structure than the content needs, look for these rules in the prompt. Remove them, or replace them with a rule that states when specific formatting is appropriate.